Players at an escape-room venue ask a tablet for hints, and the first hint of each session is slow even though the app primes Claude beforehand with a throwaway message. The developer copied the priming call from the in-game chat code, including its top-level `cache_control` field.

That field turns on automatic caching, which puts the cache breakpoint (the end of the stored prefix) on the last block. In a `max_tokens: 0` pre-warm request, the last block is the placeholder user message. The entry is keyed to the placeholder, so a follow-up with a real question won't hit it. Pre-warming on the Messages API calls for an explicit breakpoint, set on a content block that the real requests share:

```json
"system": [
  {
    "type": "text",
    "text": "You give escape-room hints without spoilers...",
    "cache_control": {"type": "ephemeral"}
  }
]
```